A contractor's parser loops over the origin of every Claude Tag setting for a client's Slack workspace. It reads five entries without trouble and crashes on the one for instructions.

The cause is the shape of `sources` in Get Slack Workspace, the beta Claude API endpoint at `GET /v1/organizations/claude_tag/slack_workspaces/{id}`. The `sources` object names the settings level each value comes from. In the example response it has one member per setting, and most members are a single object with a `type`, such as `"slack_channel"` paired with a `slack_channel_id`. The `instructions` member is an array of such objects.

```json
"model": { "slack_channel_id": "slack_channel_id", "type": "slack_channel" },
"instructions": [
  { "slack_channel_id": "slack_channel_id", "type": "slack_channel" }
]
```

The fix is to iterate over `sources.instructions` as a list and read the other members as single objects.